**Trusting session requests in a Node.js service**

A Node.js service on your network may need proof that a bearer token came from a Claude Code session in your self-hosted environment (public beta, Team and Enterprise plans). It refuses values lacking `sk-ant-cc-`, slices the prefix off, requires issuer `ccr`, your `ccpool_...` environment ID as audience and an ES256, ES384 or ES512 signature, and finally insists on the `session_worker` role. Register the runner directly, because by default a token issued behind a self-hosted Agent Proxy works only through that proxy. The tools for this are `createRemoteJWKSet` and `jwtVerify` from `jose`.

```typescript
import { createRemoteJWKSet, jwtVerify } from "jose";

const JWKS = createRemoteJWKSet(
  new URL("https://api.anthropic.com/v1/code/.well-known/jwks.json")
);
const EXPECTED_POOL_ID = "ccpool_...";

export async function sessionIdFromToken(raw: string) {
  if (!raw.startsWith("sk-ant-cc-")) throw new Error("wrong prefix");
  const jwt = raw.slice("sk-ant-cc-".length);

  const { payload } = await jwtVerify(jwt, JWKS, {
    issuer: "ccr",
    audience: EXPECTED_POOL_ID,
    algorithms: ["ES256", "ES384", "ES512"],
  });

  if (payload["ccr:role"] !== "session_worker") throw new Error("wrong role");
  return payload["ccr:session_id"] as string;
}
```